**Q: I'm SSH'd into a server running Claude Code. It says "sent 812 chars via OSC 52", yet pasting on my laptop gives me old text. Doesn't that message mean it was copied?**

It only means the text was sent. Claude Code on a remote machine can't run a clipboard tool on your local machine. Outside tmux, when you select text in fullscreen rendering or run `/copy`, it passes the text to your terminal as an OSC 52 escape sequence instead.

Your terminal then decides whether the text goes onto your clipboard, and some terminals don't act on OSC 52. Neither the `sent N chars via OSC 52` notice nor the `/copy` message confirms that the text arrived.